**Questions and answers: misleading symptoms in Claude Managed Agents**

Some symptoms in Claude Managed Agents look worse than they are. The answers below come from the troubleshooting list of launch-your-agent, Anthropic's Claude Code skill that guides a founder through building and launching an agent.

**My request returned 404. Is the feature missing?**
It may exist under another path. The skill says to look up the exact resource path in the live docs before assuming otherwise. Deployments are its example: the API serves them at `/v1/deployments`, although the docs page describing them is called `scheduled-deployments`.

**The stream has shown nothing for minutes. Has it hung?**
There are two explanations to consider. Either the curl command lacks the `-N` flag, or the run is a long one, and the skill describes 8–10 minutes as normal. Polling `.status` is the recommended alternative.

**I see `requires_action`. What is the agent doing?**
It is waiting on you. The agent needs a tool confirmation or the result of a custom tool, and the way forward is to read the most recent events and respond.

**I created objects, so why can't I see them in the Console?**
The Console, the web interface at platform.claude.com, shows one workspace at a time, namely the one selected. Your objects are in whichever workspace owns the API key you used. Find the key under Settings → API Keys, switch to the workspace it belongs to, and go to Managed Agents.